**Q: Is there a way to stop our staff from picking certain Claude models, and who in the company can change that?**

Yes, if your organization is on the Claude Enterprise plan. Model access settings let you decide which Claude models members can use, and they let you cap the effort level members can select on each model. Effort level is the amount of computation applied per response. You can apply these rules to the whole organization or to specific custom roles. The controls are in Organization settings > Models. Three kinds of people can manage them: Primary Owners, Owners, and members whose custom role grants the Identity & Access permission.